**Q: What does a vendor comparison spreadsheet from Claude look like? One giant table?**

In Claude Academy's example, which compares three payroll providers, Claude produced a spreadsheet with four tabs:

- **Pricing Comparison**: monthly costs by component, an annual total with first-year costs including onboarding, and cost per employee.
- **Features Matrix**: what each vendor includes versus what it sells as a paid add-on.
- **Contract Terms**: contract length, cancellation notice requirements, early termination penalties and price lock guarantees.
- **Integration & Support**: QuickBooks and Slack integration, support hours, and whether you get a dedicated rep.

Those tabs came from one example request, which asked Claude to compare costs and fees, onboarding timelines, contract terms, features and support options side by side.